`sha256:<hash>:<path>` is the reference that stands in for a long text argument in a `tool_use` block's `input` when Claude sends text to a connector through a file, which can happen in some organizations. In a Claude Enterprise Compliance API remote session transcript, the tool result ends with one `text` entry for each such reference. An entry has this form: a first line naming the reference, then the text.

```text
[Text from file sha256:<hash>:<path>]
<the text>
```